An access token from a federation rule can't manage admins in a Claude Console organization, even with the `org:admin` scope. Managing admins means inviting an admin, giving a member the admin role, or changing or removing an admin through the Admin API. An automated job that must do this can use an API key once an admin enables **Allow API keys to perform sensitive actions**. If that key is a personal key or a service account key, the account linked to it must also be an admin. While the setting stays on, a leaked key carries the same power.